A bike-share operator loads Claude usage into a database table whose tier and geography columns forbid empty values. The load ran cleanly for months and began failing once the job moved to the Usage and Cost Analytics API (beta).

Placeholders explain the difference. When usage had no inference geo or no service tier, the legacy Usage and Cost API filled in `inference_geo: "not_available"` and `service_tier: "standard"`. The Analytics API returns `null` for both fields in those cases. The table needs nullable columns, or the loader needs to map `null` to a label, and any sum over `"standard"` no longer includes usage that had no tier.

The old word still works as a filter. To select only rows with no inference geo, add this to the query string of `GET /v1/organizations/analytics/usage`:

```
inference_geos[]=not_available
```